**Just saved new Channel instructions for Claude. When do they kick in?**

They apply to new sessions started in that channel. The **Channel instructions** field, on the Claude Tag Configure page for a Slack channel, holds standing guidance such as the channel's purpose, conventions, and tone, and Claude reads it in every new session there. Once you save the field, sessions that begin afterward in the channel get the updated text. To see your edit take effect, check it against a session started after the save. The reach of the change is that single channel, and editing needs you signed in to your Claude organization on claude.ai.